**Review comments on a multi-platform setup script**

The script under review prepares a TypeScript service that calls Claude with the Anthropic TypeScript SDK's platform packages.

```bash
# 1. Claude Platform on AWS
npm install @anthropic-ai/bedrock-sdk
# 2. Claude Models on Google Cloud (Anthropic managed)
npm install @anthropic-ai/google-cloud-sdk
export ANTHROPIC_AWS_WORKSPACE_ID="$GOOGLE_WORKSPACE"
# 3. Microsoft Foundry
npm install @anthropic-ai/foundry-sdk
```

**Step 1: change requested.** The comment and the package disagree. `@anthropic-ai/bedrock-sdk` is for Amazon Bedrock. It supplies `AnthropicBedrockMantle`, used with the `bedrock-mantle` endpoint, and `AnthropicBedrock`, used with the `InvokeModel` API on the `bedrock-runtime` endpoint. Claude Platform on AWS calls for `@anthropic-ai/aws-sdk` and its `AnthropicAws` client, which is available in beta. Give that client its workspace ID through `workspaceId` in the constructor or through `ANTHROPIC_AWS_WORKSPACE_ID`.

**Step 2: package correct, variable wrong.** `@anthropic-ai/google-cloud-sdk` does provide `AnthropicGoogleCloud`, the beta client for the Anthropic managed offering, not to be confused with `AnthropicVertex`, which serves the Google managed one. The environment variable for this client is `ANTHROPIC_GOOGLE_CLOUD_WORKSPACE_ID`. Passing `workspaceId` to the constructor is the alternative.

**Step 3: approved.** Microsoft Foundry uses this package, and the service should create an `AnthropicFoundry` client from it.

Suggested revision:

```bash
# 1. Claude Platform on AWS (beta)
npm install @anthropic-ai/aws-sdk
export ANTHROPIC_AWS_WORKSPACE_ID="$AWS_WORKSPACE"
# 2. Claude Models on Google Cloud (Anthropic managed, beta client)
npm install @anthropic-ai/google-cloud-sdk
export ANTHROPIC_GOOGLE_CLOUD_WORKSPACE_ID="$GOOGLE_WORKSPACE"
# 3. Microsoft Foundry
npm install @anthropic-ai/foundry-sdk
```

`AWS_WORKSPACE` and `GOOGLE_WORKSPACE` are this project's own shell variables.